Letting a team skip inspection has a wider effect than prompts alone in Claude Enterprise Inference hooks: with the beta **Check files** setting on, the exempt members get no file check and aren't bound by the organization's size limit either. The exemption covers interactive sessions and only members set to **Custom roles**. Assign people to a custom role your organization created via **Manage roles** on the roles admin page (built-in roles aren't eligible), then choose that role in **Select roles to exclude**.